Claude's connection to iOS apps, available in the Claude iOS app on all Claude plans, operates through the sharing and permission systems built into the device. These are the same secure methods used with any iPhone app. In practice, drafts of messages and emails reach their destination app through the sharing system, while features such as reading the calendar or using the current location depend on permissions that the user grants and can later adjust in the device's settings.